A renovation estimator chats with contractors room by room, and every Claude Messages API call resends the history. The developer wants Claude to process only the newest measurements afresh.

Prompt caching handles this when `cache_control` sits on the final block of every request. That marked block is the breakpoint.

- **First turn, 10 blocks:** no prior entries exist, so the system writes one at block 10.
- **Second turn, 15 blocks:** block 15 has no entry. The system walks backward, finds the first turn's entry at block 10 and gets a cache hit. Only blocks 11 through 15 are processed fresh, and a new entry is written at block 15.

This works because earlier conversation content never changes and block 10 lies inside the 20-block lookback window. The final-block approach keeps hitting as long as each turn adds fewer than 20 blocks.